**Choices on a "You should know" note**

**Learn more**, **Knew this already** and **Dismiss** are the choices on a note from Claude Code's "You should know" mod (v2.1.287 or later, off by default). Each has a digit beside it:

```text
  1: Learn more   2: Knew this already   0: Dismiss
```

To answer, type only that digit into an empty prompt input. **Knew this already** closes the note and marks its topic as known, **Dismiss** just closes it, and **Learn more** opens a short explanation.